Round after round, a Claude-powered language tutoring bot scores higher on the examples its developer keeps reading, while the examples she set aside barely change. She wonders whether to mention it in the write-up.

She should. In an eval hill-climb (`/claude-api hillclimb`), where a fixed eval is rerun after each codebase change, the cases read for ideas are the train set and the cases kept unopened are the test set. The report's per-round table puts train and test scores in adjacent columns, and reading down those two columns gives the generalization-gap trajectory: how far the gains on studied cases carry over to unseen ones. When the columns diverge round over round, the final report states that explicitly. For the tutoring bot, she adds a plain sentence saying that train climbed while test stayed nearly flat across the rounds.